**Q: Building a checklist for an MCP tunnel compromise in Claude Enterprise. After "archive" and "stop the stack", what are the remaining boxes, in sequence?**

Four remain, in this order:

1. **Remove the connectors.** An Owner (Owner or Primary Owner) takes out each custom connector that points at the tunnel domain, unless they're already gone.
2. **Notify Anthropic and investigate.** Contact your Anthropic account team, rotate the OAuth tokens and secrets that the servers behind the tunnel issued, and review the logs.
3. **Delete the stored credentials.** Preserve one evidence copy first if your security team needs it.
4. **Set up a new tunnel.** The Owner and the engineer who runs the stack do this together, with new tokens and a new certificate authority (CA).

These steps apply only to a tunnel that was archived.